The `sample_data/` folder of the Claude Skills Cookbook holds four financial datasets. `financial_statements.csv` contains quarterly P&L, balance sheet and cash flow data. `portfolio_holdings.json` describes an investment portfolio with performance metrics. `budget_template.csv` is a department budget with variance analysis, and `quarterly_metrics.json` records KPIs and operational metrics. The cookbook, Anthropic's guide to Claude's Skills feature, describes these datasets as realistic.